Prompt caching is not switched on by a message thread. With this beta Claude Messages API feature, later turns send only new messages whether or not caching is requested. The optional top-level `cache_control` asks for caching on each turn; leave it out and nothing is cached unless you place cache breakpoints yourself. The Python SDK thread helper takes the field directly:

```python
client = anthropic.Anthropic()

thread = client.beta.messages.thread(
    model="claude-opus-5-6",
    max_tokens=1024,
    cache_control={"type": "ephemeral"},
    system="You are a tutor for algebra students.",
)
```